An administrator at a design agency listed several Microsoft Purview sensitivity labels so that Claude would not get content carrying them. Later the agency moved a team to the Anthropic-hosted route for Microsoft 365, and he assumed that his list would carry over. The agency runs Claude Desktop on third-party inference.

The list does not carry over, because each Microsoft 365 connector gets its blocked labels from a different place. The local connector, built into the desktop app, blocks content by the labels listed in its `sensitivityLabels` configuration. The remote connector, hosted by Anthropic, follows the labels that a Claude Enterprise organization blocks for the tenant, and the local connector's label list doesn't apply to it.

For the team that moved, the labels that count are those blocked by a Claude Enterprise organization for the agency's tenant.